**Questions and answers on "A guide to the anatomy of effective commerce agents"**

*Who wrote it, and for whom?*
Ali Shazal and Matthew Koen wrote this Anthropic article on the Claude Platform, dated September 2, 2026. It addresses engineers and engineering leaders building commerce or other consumer-facing agents. Its three parts are architecture; latency and cost; and production, which spans memory, safety, evals and scaling the work across an organization.

*Why does it discourage one subagent per domain?*
The authors see a commerce conversation as one tightly coupled session running across multiple intents and turns. The orchestrator is the agent that holds the cart or staged changes, the user's preferences and the history, so every handoff to a subagent loses state. That loss often hurts response quality. Each handoff can also cost several times the tokens, and it adds seconds of latency.

*Are subagents ever useful?*
Yes, when the orchestrator can call one as a tool for a narrow or self-contained task that gains from having its own dedicated context window. Deep research is a common production case: document searching and reading, writing and running code, traversing data models and hitting dead ends all take place inside one or more subagents, and just a compact answer goes back.

*How should instructions be divided between the system prompt and skills?*
Mainly by frequency of need, since loading a skill, an instruction set brought into the main agent, costs a model turn. As a starting point, material relevant to a third or more of traffic goes in the system prompt and the rest goes in skills, whether that share was anticipated before launch or observed in production. The authors caution that the answer depends on traffic distribution and on the behavior that evals reveal.